**Q: I launched Claude Code with `--restricted` and `--dangerously-skip-permissions` together and it failed with `Error: bypassPermissions not supported in restricted mode`. What now?**

Those two options can't be combined. Claude Code refuses `bypassPermissions`, the permission mode that disables most prompts and safety checks, in any session started with `--restricted`. The `--restricted` flag requires Claude Code v2.1.248 or later.

Pick the one you need. To stay restricted, remove the flag or setting that enables bypass, such as `--dangerously-skip-permissions`. To keep `bypassPermissions`, start without `--restricted` or `CLAUDE_CODE_RESTRICTED`:

```bash
claude --permission-mode bypassPermissions
```

Use bypass mode only in isolated environments like containers, VMs, or dev containers without internet access, where Claude Code cannot damage your host system.